**I assume Community Funding NZ only lists government grants. Our sports club usually applies to trusts, so would it be any use to us?**

That assumption is mistaken. Government programmes are one of five kinds of funder in the Community Funding NZ database. The other four are councils, community trusts, gaming trusts and foundations, so two categories of trust are covered. Across those five types, the database holds more than 380 New Zealand community grant funders. Community Funding NZ, a plugin from All Too Human in the Claude marketplace, gives your AI direct access to all of them.